The founder of a gear-review site for cyclists asks his developer to put the frontier model at its `high` effort level behind the site's product-research agent, expecting it to outscore the cheaper Claude models.

Anthropic's DeepResearch Bench II measurement of November 3, 2026, did not show that for Claude Fable 5.2, which ran before its release. On the 44 fully graded research tasks, Claude Fable 5.2 at `high` was 0.5 points above Claude Sonnet 5.5 at `high`. The 95% interval, -1.2 to 2.2, includes zero, and the cost was about 4.3 times as much. Against Claude Opus 5.5 at `medium` it came out 1.9 points lower (-3.6 to -0.2) at about 2.9 times the cost.

On Claude Platform, models are best compared on cost per completed task. The developer should trial Claude Sonnet 5.5 and Claude Opus 5.5 on real product questions before paying for Claude Fable 5.2.